An SSH remote doesn't remove the need for a saved sign-in on gitlab.com, bitbucket.org, or Azure DevOps: Claude Code needs one, typically a token, for SSH and HTTPS alike. A git sign-in that your host accepts is enough for the commit, push, and pull request to happen right away, and `glab` (GitLab CLI) users can have that sign-in used to open the pull request. This is how `/ship` signs in, except with a Claude API key, cloud provider, Claude apps gateway, or HIPAA-ready organization, where it doesn't push.